**Viewing and changing TRES Finance configuration from Claude Code**

A TRES Finance user who wants to look up or change configuration while working in Claude Code has a dedicated skill for it. Both the settings of the organization and those of individual blockchain or exchange platforms can be read and edited, with requests going through the TRES MCP GraphQL API. The skill is called `tres-settings-management`, and it ships in `tres-finance-plugin`, which is hosted in the anthropics/claude-plugins-community repository on GitHub.